# Briefing: Building Blocks in the Official Claude Code Plugin Catalog

**Subject.** The claude-automation-recommender skill belongs to the claude-code-setup plugin in the repository anthropics/claude-plugins-official. Its plugins reference describes a Claude Code plugin as an installable collection of skills, commands, agents and hooks, added through `/plugin install`. Several catalog entries relate directly to those building blocks.

**Authoring.** plugin-dev serves people who build Claude Code plugins. It supplies skills for creating each of the four components: skills, hooks, commands and agents. The recommender suggests it when the signal is that the user is building plugins.

**Hooks.** hookify handles automation rules by creating hooks, meaning automatic actions, from conversation patterns. It is the recommendation when a user wants automation rules.

**Writing and reworking code.** feature-dev offers an end-to-end workflow with agents for developing features. code-simplifier targets refactoring and makes code simpler while its functionality is preserved.

**Security.** security-guidance raises security awareness by warning about security issues when editing. Security-sensitive code is the signal that leads the recommender to it.

**Language support.** The reference names eleven official language server (LSP) plugins. Five carry a plain language name and cover that language: kotlin-lsp (Kotlin), swift-lsp (Swift), csharp-lsp (C#), php-lsp (PHP) and lua-lsp (Lua). typescript-lsp covers both TypeScript and JavaScript. The remaining five are pyright-lsp for Python, gopls-lsp for Go, rust-analyzer-lsp for Rust, clangd-lsp for C/C++ and jdtls-lsp for Java.